**Q: A colleague told me the XO Medtech plugin for Claude is only a connector, with no skills in it. Is that right?**

No, your colleague is mistaken. The XO Medtech plugin includes five skills in addition to its Xo connector:

- `campaign-health-check` summarizes how one campaign, or all of them, is doing.
- `daily-outreach-todo` works through today's outreach to-do list for a campaign.
- `draft-in-my-voice` drafts or redrafts an outreach email or LinkedIn message with a saved voice prompt, or saves a new voice prompt.
- `plan-outreach-sequence` picks a segment of companies and contacts and drafts their first outreach emails for review.
- `push-approved-to-crm` approves a contact's outreach email and sends the contact, company and email to the connected CRM, with the user's confirmation at each step.